Two syncs stand between a memory changed in one running session and its appearance in another, when self-hosted Claude Managed Agents sessions (beta) share a memory store. The session that made the change has to sync, and so does the session that should see it. Don't design around a fixed propagation time, because none exists. If stale memories linger too long and more memory store requests are acceptable, reduce the minimum gap between syncs with `memory_sync_interval` on `EnvironmentWorker` (`memorySyncIntervalMs` in TypeScript, `MemorySyncInterval` in Go).